Say you want reports to show the Hiring plans project's usage under `CC-2075`. Start by looking up the `cost_code` tag key through the Admin API. If that key accepts only listed values and `CC-2075` is missing, add it. Next, find the claude.ai project's ID, and finish by setting the tag. Reports then count the project's usage under `CC-2075`. These four steps are how a project gets a Claude Enterprise project tag, a beta feature.